Before writing any code, an engineer at a wind-farm maintenance company drafts a one-page plan for pushing each crew's Claude add-ons into Slack automatically. Her manager asks what could go wrong.

The plan relies on the Claude Tag API (beta, Claude Enterprise organizations only) to manage the plugins of a Claude Tag Bundle, which supplies Claude's tools in the Slack channels and workspaces that it's attached to. Two considerations belong on the page:

1. **A key can add code to Claude's sessions.** An Enterprise Admin API key with the `write:claude_tag` scope alone can add a plugin, so few people should hold one.
2. **Some organizations can't add plugins.** Organizations with restricted changes include ones that store data outside the US.

The first point decides who receives the automation's key. The second she should check before building, starting with where her organization stores its data.